# Questions about running an IP allowlist after launch

IP allowlisting is a beta feature for Claude Platform and Claude Enterprise organizations. It denies covered requests whose public IP address is missing from the organization's list.

**How do I find an address that I forgot?**
Monitor your applications for 403 `permission_error` responses. The Messages API, for example, returns one with the message `Your IP address isn't in this organization's allowed range.` Add the missing public address to the list. Claude Enterprise organizations should also have people on every network check that they can open Claude.

**Everything passed on the first day. Can I stop watching?**
Not yet. Jobs that run only daily or weekly may not have sent a request, so keep checking until they have run.

**I added the address and requests still fail. Why?**
An edit can need up to 15 minutes to take effect. For Claude Enterprise, the wait can be longer on already open connections, in the Office add-ins and in Remote Tools.

**Why did a remote teammate lose access without any edit to the list?**
One possible cause is a new address, since home and mobile addresses can often change with no notice. The teammate can reconnect through a listed network such as the VPN.

**Can I see a history of changes to the list?**
Yes, if your organization has set up the Compliance API. Its Activity Feed logs changes to the allowlist so that you can audit them.